**I'd rather Claude looked up my tools with ordinary phrases than with pattern syntax. Which option in the Claude API does that? I heard searches get cut off at 200 characters.**

Use the BM25 variant of the tool search tool. It is available on Claude 4.5 and later models, and with it Claude searches your tool catalog using natural language queries:

```json
{
  "type": "tool_search_tool_bm25_20251119",
  "name": "tool_search_tool_bm25"
}
```

The 200-character figure belongs to the other variant: it is the maximum pattern length for regex search (`tool_search_tool_regex_20251119`). A BM25 query has a higher ceiling, with a maximum length of 500 characters. In the response, the text that Claude searched for appears as `query` in the `input` of the `server_tool_use` block.